**I'm new to OAuth. When users sign in with Claude, can I avoid putting all the request parameters in the URL the browser visits?**

Yes, use a pushed authorization request, usually shortened to PAR. In Sign in with Claude, which is in beta, your back end can send the authorization values, such as `state`, `nonce`, `scope` and the code challenge, straight to `auth.claude.com`. A confidential app includes its client assertion, a short-lived JSON Web Token issued by your identity provider; a public client omits it. In return you get a short-lived `request_uri`. The browser's authorization URL then holds just two things: your client ID and that `request_uri`.